# Design note: machines and cloud identities around the self-hosted Agent Proxy

**Scope.** This note records placement and identity choices for Claude Code's self-hosted Agent Proxy (public beta) on a Linux VM. Runners are the machines that host sessions and send their traffic through the proxy. The orchestrator starts on-demand runners.

**A dedicated VM.** The proxy shares its VM with nothing, and no runner or session runs there. The VM's disk contains the proxy's keys and any stored secrets, so the VM must be protected. SSH is allowed only from the network the administrator connects from. The address is fixed, since the runners' hosts entries and their egress rule, which limits where they can connect, both name it.

**Other disks.** Protection extends to runner and orchestrator disks. They can contain the environment secret, or code and transcripts from other sessions.

**The proxy VM's cloud identity.** Two options are acceptable: no cloud identity, or an identity of its own that has only what the proxy needs. The cloud's default account is not used.

**Session use of that identity.** Two things come before sessions are allowed to use the proxy's cloud identity. Secret stores and other risky hosts are kept out of the identity's entry in the secrets file, and best-effort blocks on dangerous cloud calls are turned on with the `SELF_HOSTED_AGENT_PROXY_BLOCK_DANGEROUS_CLOUD_CALLS` environment variable.

**The orchestrator.** It gets an identity that sessions can't use.

**VM cleanup.** Where a runner's start script deletes its VM, each runner is permitted to delete only its own VM. On a cloud that can't enforce that limit, finished VMs are deleted from outside the runner.